One company on a freshly generated list of ideas catches a senior analyst's eye, and she wants a financial model for it. The sector research is done; how does that single name move on to modeling?

The `market-researcher` managed-agent template in Anthropic's GitHub repository anthropics/financial-services handles this with a handoff. Its own pipeline runs from a sector or theme through industry overview, competitive landscape, peer comps and an ideas shortlist to a research note. To model a single name surfaced in the ideas shortlist, it emits a `handoff_request` for `model-builder`.

The script `scripts/orchestrate.py` then routes that request as a new steering event, the kind of message that tells a deployed agent what to work on. For the analyst, the path has two steps: the `handoff_request` addressed to `model-builder`, and its routing by `scripts/orchestrate.py`.